**I'm on Linux and assumed Claude Code's Bash sandboxing needs nothing beyond typing `/sandbox`. Is that right, and is my WSL2 laptop any different?**

There is one step before that, on both machines. On Linux and on WSL2, Bash sandboxing needs two packages installed first. The order is:

1. Install the two packages.
2. Run `/sandbox` in Claude Code and choose a sandbox mode.

The "Set up Bash sandboxing" guide in the Claude Code docs covers both steps, so follow it for the package installation. Bash sandboxing runs Claude's shell commands under limits set by your operating system, and it stays off until you turn it on. On Windows, running Claude Code in WSL2 is the way to use it, so the package step applies there.